**From SHOULD to MUST on MCP's POST streams**

In the 2025-11-25 version of the Model Context Protocol (MCP) Streamable HTTP transport, a server answering a POST could send requests and notifications ahead of its response, and those messages only **SHOULD** relate to the client request that started the exchange. Making no edit to that wording was one possible course. The proposal that tightened it to **MUST**, SEP-2260 from 2026-02-16, listed this do-nothing course among its alternatives as "Keep Current Ambiguity" and turned it down. Any revisions after SEP-2260 reached Final status are found in the current specification and its changelog.